The PDF Viewer plugin's `/pdf-viewer:open` command, in Anthropic's GitHub repository anthropics/knowledge-work-plugins, lists three supported sources for a PDF. The first is local files, given as paths or dragged and dropped into the working directory. The second is arXiv links. The third is any direct HTTPS PDF URL, with the condition that the link must point to the PDF itself and not to a landing page.